A marketing operations analyst is tidying up the recorded-content collections left over from past product launches. She needs to inspect one collection, edit another and remove a third. In the Zoom Events API each of these is a Video On-Demand (VOD) channel, identified by its hub ID and channel ID. The Events reference in the Zoom plugin, a partner-built Claude plugin in Anthropic's knowledge-work-plugins repository, gives three operations on that one path:

```
GET    /zoom_events/hubs/{hubId}/vod_channels/{channelId}   getVODChannelDetail
PATCH  /zoom_events/hubs/{hubId}/vod_channels/{channelId}   UpdateVideoChannel
DELETE /zoom_events/hubs/{hubId}/vod_channels/{channelId}   DeleteVODChannel
```

Channel details come back from GET, updates go through PATCH, and DELETE removes the channel. The update operation is named `UpdateVideoChannel`, so a search for "VOD" among operation IDs will miss it. The base URL is `https://api.zoom.us/v2`.